**I'd like to change how much the MCP tunnel proxy logs, and maybe point it at a different certificate path too. Which Helm values control the proxy's own settings?**

Anything you put under `gateway.config.*` in the Anthropic Helm chart passes through to the proxy configuration file. For logging, set `gateway.config.log_level`. Other fields that people commonly adjust are `upstream.allowed_ips` and `upstream.tls`, also placed under `gateway.config`.

The certificate path is one you can't change there. Three fields belong to the chart, which always sets them itself: `listen_addr`, `tls.cert_file`, and `tls.key_file`. A value you give for any of those in `gateway.config` has no effect.

Note that MCP tunnels on Claude Platform are in research preview, with access by request.